**Q: I've handled Text Completions streaming with Claude before. Can I assume Messages streaming is the same thing under a new name?**

That assumption will cause trouble, because Messages streaming is the more complex of the two formats. A streamed Messages response from the Claude API can contain multiple content blocks, and those blocks can be of varying types. Code carried over from Text Completions streaming therefore needs to allow for more than one block in a response and for blocks that differ in type.

The comparison dates from July 2, 2024, when it appeared as a reference answer in the evaluation set of the Claude Cookbook guide to retrieval augmented generation (RAG).